**Keeping a person in a Claude Team organization without using a seat**

Someone can stay in a Claude Team plan organization while taking up nothing from its seat limit. The trade-off is access: that person is unable to use Claude until a Standard or Premium seat is given to them again. The seat tier selection that puts a member in this state is called "No seat assigned."